**Q: I dropped effort to `low` to stop Claude from reasoning, yet it still thinks on my trickier prompts. What gives?**

Effort in the Claude API is a behavioral signal to the model rather than a strict token budget, so a low level doesn't switch thinking off. On models that support effort, Claude at a lower level still thinks when a problem is difficult enough; it just thinks less than it would at a higher level. Where adaptive thinking is available, effort is the recommended way to control thinking depth. On Claude Opus 5.6 and Claude Fable 5.2, for instance, adaptive thinking is always on, and effort is your main control over how much of it happens.